**How do I work out the most that prompt caching could save us on the Claude API?**

Start by isolating the input that is both shared across requests and byte-stable, meaning identical from one call to the next. That portion is your would-be cached prefix. Take what you spend on it today and re-bill it at the cache-read rate of the model you actually run. The gap between the two figures is the savings ceiling, the upper bound on what caching can give you.

The cache-read rate is a fraction of the base input price, but the fraction differs by model. Look it up on Anthropic's Pricing page for your model rather than reusing one figure across all of them.